**On my computer, does Claude's voice chat switch itself off after one answer, or do I have to end it somehow?**

You end it yourself. On the web and in Claude Desktop, voice mode (the beta feature for spoken conversations with Claude, available on all plans) does not turn off after a single reply. Claude stays in voice mode until you click the "Stop" button.

Look for that button in the lower right corner of the chat window. It is the same corner where you selected the sound wave symbol to turn voice mode on. Until you click "Stop", you can keep speaking and Claude keeps responding.